A half-built presentation, report, or video may come back from Claude Sonnet 5.5 when the person asking only wanted a few suggestions. The cause is a request with no stated limit, such as "show me what you can do with this." Users can prevent it by asking explicitly for ideas or a plan. Developers can cover every conversation at once by placing an ideas-first instruction in the system prompt:

```text
When the user asks for ideas, options, or a plan, give them that and stop. Don't start building or changing anything until they say to go ahead.
```